All nine models, Messages API only: that pattern describes three of the platforms that offer preserved thinking, which decides whether reasoning sent back in a thinking block can be used. The nine are Claude Haiku 5.5, Claude Sonnet 5.5 and 5.6, Claude Opus 5.5 and 5.6, Claude Fable 5.1 and 5.2, and Claude Mythos 5.1 and 5.2. The platforms that fit the pattern are Claude Models on Google Cloud (Google managed), Amazon Bedrock (bedrock-runtime), and Microsoft Foundry (hosted on Anthropic).